Customers with committed cloud spend can be allowed by a reseller partner to use that spend, and the partner can choose whichever architecture works best for it. Anthropic groups these options with the ability to resell Claude on Amazon Bedrock, under the heading unified architecture, as a feature of its reseller program for the Claude Partner Network.